**Briefing: what changes for staff at an AI-enabled investment firm**

This briefing summarizes what Anthropic's guide "The AI investment firm" says about people and roles.

**The constraint on senior people.** The guide counts senior judgment as part of the edge a firm already holds, alongside its proprietary data and house methods. Those people have a limited number of hours. Once they put their way of working in writing, Claude can carry their methods to more names, deals and decisions than they could reach alone, with more sources behind each one.

**Junior and senior work.** Written methods take the form of skills, which are sets of instructions that Claude follows much like an employee would. Because skills encode the firm's best practices, junior employees don't have to start from zero. Senior employees spend more of their time on judgment calls and coaching than on checking junior work.

**Roles.** One of the guide's practices is to redesign roles for human-agent work. Leading firms, it says, expand existing roles and add new ones. The examples it names are:

- skill authors
- eval owners (evals are scored tests of an agent on the team's real work)
- agent operators

The same firms rethink how junior staff learn the job.

**Handoffs.** An agent can take a task through several steps. For that reason, the guide says, handoffs between people become simpler, and this holds both within a team and between teams.